Cowork is the agentic-work tab in the Claude Desktop app. Its sessions run on Claude Code, but by design Cowork does not receive server-managed settings from the claude.ai admin console. The `availableModels` list in those settings, which restricts the models users can select, is a special case: claude.ai can apply it to Cowork, and the organization's plan decides whether it does. Team plans have a non-empty list applied, while claude.ai stopped applying it on Enterprise plans on November 30, 2026.